**A Claude Code mod's `Button` in the Desktop app and VS Code**

`Button`, an element that Claude Code mods draw, presents its hotkey differently by app. In the Desktop app, the hotkey appears as a small key beside the label, or beside the children if the button has any. That holds for the default bracketed style and for `plain: true` alike. In the VS Code extension, the button shows its label, and the hotkey does nothing in either style.